A request can linger as `pending` even after a script has given the Claude Enterprise member a bigger limit. This happens when the script set the limit directly through `POST /v1/organizations/spend_limits`, which changes the per-user limit and leaves the increase request untouched. To write the per-user limit row and clear the request in one step, the Spend Limits API offers `POST /v1/organizations/spend_limit_increase_requests/{id}/approve`.